Tomás saves downloaded Artifacts under the names the server suggests, and a file that is plainly not text lands on disk with a `.txt` extension.

The Compliance API's Download Code Artifact Content endpoint names files this way on purpose. It sends `Content-Disposition: attachment; filename*=utf-8''<name>` (RFC 5987), where `<name>` is `{artifact_id}.zip` for a ZIP archive and `{artifact_id}.txt` otherwise, whatever the content is. The real type is in `Content-Type`: `application/zip` for a ZIP, otherwise the stored MIME type. Tomás should pick his file extension from `Content-Type`. Responses also carry `Cache-Control: no-store, private`.

Saving the headers alongside the body lets his script read them:

```bash
curl https://api.anthropic.com/v1/compliance/apps/code/artifacts/$ARTIFACT_ID/content \
    -H 'anthropic-version: 2026-10-21' \
    -H "Authorization: Bearer $ANTHROPIC_COMPLIANCE_API_KEY" \
    -D headers.txt -o body
```